**`jwt_lifetime_too_long` on Idira SWA to Claude API. Would lowering `token_lifetime_seconds` on my rule clear it?**

That setting limits how long Anthropic access tokens last, and this failure is about a different token. The reason refers to the JWT-SVID, the identity token that Idira Secure Workload Access (SWA) issues and your workload presents through Workload Identity Federation. By default, Anthropic rejects JWT-SVIDs that last longer than `3600` seconds. You have two fixes, and either one works:

- Lower the SWA trust domain's `jwt.token_ttl` to `3600` seconds or less.
- Raise the federation issuer's maximum lifetime in the Claude Console.

To see the current lifetime, decode a JWT-SVID where the workload runs and subtract `iat` from `exp`.